After a dependency upgrade, the monitoring dashboard of a parcel-tracking assistant shows no outgoing requests to Claude, although customers still get answers. No error appears in the logs.

The team moved the `anthropic` Python SDK from 0.x to 1.x, and in 1.x the SDK's HTTP layer changed from `httpx` to `httpx2`, its maintained fork. Tracing tools and HTTP mocks that work by patching `httpx` silently stop seeing the SDK's traffic. For tracing, the names to look for are `HTTPXClientInstrumentor`, `opentelemetry.instrumentation.httpx` and Sentry's `HttpxIntegration`.

```bash
rg -n -F -e "HTTPXClientInstrumentor" -e "HttpxIntegration" -e "import httpx" -e "from httpx"
```

The two import patterns find a related group: modules that may hand `httpx` objects to the SDK. Each hit needs review against the new HTTP layer, as do any `httpx-aiohttp` entries in the project's manifests and lockfiles.